**Comparing Claude plans for life science teams**

Anthropic's Claude for Life Science Teams page lists four plans in two pairs. Pro and Max form the first pair, with Max building on Pro. Team and Enterprise form the second, with Enterprise building on Team.

| Plan | Described as | What it includes |
|---|---|---|
| Pro | For everyday productivity | Life sciences plugins and skills; file creation (docs, slides, spreadsheets and PDFs); research; Claude Code; life sciences guides and docs |
| Max | Get the most out of Claude | Everything in Pro, plus 5x Pro usage every 5 hours and every week, higher output limits for all tasks and early access to advanced Claude features |
| Team | For collaboration across organizations | Life sciences plugins and skills; file creation; single sign-on (SSO); central billing and administration; Claude Code; life sciences guides and docs |
| Enterprise | For businesses operating at scale | Everything in Team, plus more usage, HIPAA-ready infrastructure (added cost), an enhanced context window, a Compliance API for observability and monitoring, SSO and domain capture, and custom data retention controls |

Several items appear on both the Pro and Team lists: the life sciences plugins and skills, file creation, Claude Code and the guides and docs. Team's list also carries SSO and central billing and administration. HIPAA-ready infrastructure is an Enterprise item and is marked as an added cost.

Nonprofits and academic institutions have one more option, because the Team plan for research labs is available to them.

The same conditions cover all four plans. Usage limits apply, listed prices don't include applicable tax, and prices and plans are subject to change at Anthropic's discretion.